A consent form drafted against 21 CFR 50.25 should tell participants the purpose, duration and procedures of the research, its experimental nature, its risks and discomforts, benefits and alternatives, how confidentiality works, any applicable compensation, that participation is voluntary, that they can withdraw, and whom to contact. The consent process also complies with 21 CFR Part 50, ICH-GCP E6(R2) and institutional review board (IRB) requirements, plus HIPAA Authorization in US studies. This list is given by the clinical-trial-protocol skill in Anthropic's anthropics/life-sciences repository.